**I chose Update marketplace in Claude Code's `/plugin` panel and most plugins updated, but one was left behind. Is that a bug?**

Probably not. **Update marketplace**, on the **Marketplaces** tab, doesn't update two kinds of plugin: one that has a `command` source, and one whose marketplace entry sets a `headersHelper` command. The option reports any plugin it left for you, so you can see which ones still need attention. Update such a plugin individually, either from its view on the **Installed** tab in `/plugin` or from your shell:

```bash
claude plugin update <plugin>@<marketplace>
```

Replace `<plugin>` with the plugin's name and `<marketplace>` with the name of the marketplace you installed it from.